Tomasz built a skill that his colleagues keep asking for, and he has been pasting its instructions into messages one person at a time. He works at a telehealth company whose HIPAA-ready Claude Enterprise organization has the HIPAA configuration applied to Claude Code (local mode) and Claude Cowork (local mode).

Skill sharing is what he needs, and the setting to request depends on the audience. To share with one member or with the whole organization, an Owner must turn on skill sharing. To share with a group, an Owner must turn on Share with groups. Both settings sit in the "Policy" tab of Organization settings > Plugins & skills, and both are off until an Owner changes them. Anthropic's Business Associate Agreement (BAA) covers neither sharing with members or the organization nor sharing with a group.